# The Four Shell Scripts Inside `ant-apply.yml`

Anthropic's example workflow for `ant apply`, the `ant` CLI command that syncs Claude API resources from files, runs on `ubuntu-latest` at each push to `main` and has no pull request plan. After checking out `main`, it executes four scripts.

**Install.** The `linux_amd64` tarball of version 2.24.0 comes from the GitHub releases of `anthropics/anthropic-cli`, and the binary lands in `/usr/local/bin`.

```bash
VERSION=2.24.0
curl -fsSL "https://github.com/anthropics/anthropic-cli/releases/download/v${VERSION}/ant_${VERSION}_linux_amd64.tar.gz" \
  | sudo tar -xz -C /usr/local/bin ant
```

**Token.** The job, which holds `id-token: write`, asks GitHub for an OIDC token with the audience `https://api.anthropic.com`. `jq -r` pulls `.value` from the response into the file used for Workload Identity Federation.

```bash
curl -fsS -H "Authorization: Bearer $ACTIONS_ID_TOKEN_REQUEST_TOKEN" \
  "$ACTIONS_ID_TOKEN_REQUEST_URL&audience=https://api.anthropic.com" \
  | jq -r .value > "$ANTHROPIC_IDENTITY_TOKEN_FILE"
```

**Apply.**

```bash
ant apply --yes .
```

`--yes` skips the confirmation prompt. Dropping it would leave a printed plan and the error `cannot ask for confirmation without a terminal; re-run with --yes to apply, or --dry-run to see the plan only`.

**Commit.** The lockfile `claude-lock.json`, which stores resource IDs, returns to the branch.

```bash
git diff --quiet claude-lock.json && exit 0
git config user.name "github-actions[bot]"
git config user.email "github-actions[bot]@users.noreply.github.com"
git commit -am "Update claude-lock.json [skip ci]"
git pull --rebase
git push
```

An unchanged lockfile stops the script at its first line. The rebase picks up commits that reached `main` mid-apply, which would otherwise cause the push to be rejected. Only a lockfile already tracked by Git is committed, so apply once locally and commit the result before turning the workflow on.